**Matching API statuses to Console labels**

A developer at a fitness-coaching app builds an admin panel showing the state of the company's Google Cloud Storage bucket for Claude. His panel says `available`, a colleague's Claude Console says Ready, and they suspect a bug.

Both describe the same state. For customer-owned storage in Enterprise Frontier Safeguards (EFS, in beta on Claude Platform), the Admin API's External Storage is Anthropic's record of your bucket. Its `status.type` maps to a label under **Storage destinations**:

| `status.type` | Console | Meaning |
| --- | --- | --- |
| `pending_configuration` | Needs setup | Registered, not yet activated. |
| `available` | Ready | Activated, and no workspace uses it. |
| `active` | Active | At least one workspace is set to use it. |
| `draining` | Draining | No workspace uses it now, but at least one did before. |

The panel shouldn't present `draining` as safe to delete. In that state, keep the bucket and Anthropic's access to it.